How can an interface keep looking alive through all of Claude's reasoning when status lines are irregular? At the start, it displays a spinner or similar indicator of its own, because a thinking block isn't guaranteed to send any line. Later on, an estimated token count added to the same Messages API stream carries the progress display, because lines may cease before reasoning does and that silence isn't a stall. These practices apply to thinking titles, requested in beta with `thinking.display` set to `"titles"`.